# A planning conversation: end customer ZDR on Claude Models on Google Cloud (Google managed)

Two engineers work at a vendor that serves its product through Claude Models on Google Cloud (Google managed). Anthropic has told the vendor that its end customers apply directly for zero data retention (ZDR).

**Priya:** Our admin is ready to accept the Platform Zero Data Retention terms in the Verification Portal. Any reason to wait?

**Tom:** Yes. Because we're on a cloud platform, we contact our Anthropic account team before accepting. They might need to set up access first.

**Priya:** Where do we create user profiles and enrollment links, the records and links our customers use to apply? In Google Cloud?

**Tom:** No, those still come from an organization on the Claude API. We also need linked Google Cloud projects, and we can't unlink them ourselves. Amazon Bedrock has the equivalent rule for AWS accounts.

**Priya:** Suppose we turn on ZDR for our one project and sort customers out in code.

**Tom:** That's risky, because ZDR can cover the whole project. The project that serves end customers Anthropic hasn't approved must have ZDR kept off it.

**Priya:** Then how do approved customers' requests get ZDR?

**Tom:** We ask the account team how to send approved traffic. That advice holds on Amazon Bedrock and Microsoft Foundry too, where ZDR can likewise apply to an entire account or subscription.